**The inline `clientSecret` in the Box entry for MDM or a bootstrap server**

The `clientSecret` field inside `oauth` carries the Box OAuth client secret directly in the Box server entry. It is an option when configuration for Claude Desktop on third-party inference is managed through MDM or a bootstrap server instead of the Enterprise Admin Console. The entry looks like this:

```json
{
  "name": "Box",
  "transport": "http",
  "url": "https://mcp.box.com",
  "oauth": {
    "clientId": "YOUR_BOX_CLIENT_ID",
    "clientSecret": "YOUR_BOX_CLIENT_SECRET",
    "authorizationServer": ["https://api.box.com"]
  }
}
```

The client ID and secret come from the Box Admin Console.